`modelId` is the argument of Boto3's `invoke_model` that names the Claude model on Amazon Bedrock's `bedrock-runtime` endpoint. The separate `body` argument is a JSON string holding `max_tokens`, `messages` and `anthropic_version`. After the call, read and parse the response body; its `content` field holds Claude's output.

```python
import boto3
import json

bedrock = boto3.client(service_name="bedrock-runtime")
body = json.dumps(
    {
        "max_tokens": 256,
        "messages": [{"role": "user", "content": "What is a palindrome?"}],
        "anthropic_version": "bedrock-2023-05-31",
    }
)

response = bedrock.invoke_model(
    body=body, modelId="global.anthropic.claude-opus-5-6"
)
response_body = json.loads(response.get("body").read())
print(response_body.get("content"))
```

Claude Opus 5.6 is a Covered Model, so meet its data retention requirement before calling it.